# Three metrics to chart for an agent that consults an advisor

An agent built on the advisor tool (beta header `advisor-tool-2026-03-01`, Claude Messages API) pairs an executor model with a stronger advisor model. The following metrics can be computed from its responses.

## 1. Consultation rate

If `tool_choice` cannot force the advisor call in your setup, you depend on prompting: a mid-conversation nudge (a reminder sent as a user message) for non-Opus executors, or Opus-specific prompting for Opus executors. A prompt makes no guarantee, so count the calls. In Python:

```python
advisor_called = any(
    block.type == "server_tool_use" and block.name == "advisor"
    for block in response.content
)
```

## 2. Spend by model

Split `usage.iterations[]` on `type`. Price the `"advisor_message"` entries at the advisor model's rates and the `"message"` entries at the executor model's rates. The advisor runs as a separately billed sub-inference, so the top-level `usage` totals contain none of its tokens and cannot feed this chart alone.

## 3. Advisor cache reads

This metric matters when `caching` is set on the advisor tool definition. Plot `cache_read_input_tokens` from each `advisor_message` entry by call number within the conversation. The value should become non-zero at the second call and on later ones, since each advisor prompt repeats the previous prompt and appends one segment.

## Collecting the numbers from a stream

Streaming clients receive the `advisor_tool_result` fully formed in a single `content_block_start` event, without deltas, and executor output then resumes. The advisor's token counts arrive afterward, in a `message_delta` event that carries the updated `usage.iterations` array. Read metrics 2 and 3 from that event.